Endpoints for organization webhooks (beta on the Claude API) depend on a customer-managed encryption key from the moment that key encrypts any one of their values. The values in question are `name`, `description`, and the signing secret, and the key is the one used by the organization's default workspace. During any period in which Anthropic can't use the key, the deliveries and requests that need it fail. A failing request usually comes back with a `500` error.